Failed calls to one Compliance API endpoint can leave a mark on the parent organization's shared budget in two ways. First, its own lower per-parent limit counts only requests the shared limit has already admitted, so being refused by that lower limit still spends one shared request. Second, a 404 is charged to both limits if the feature is unavailable to the requested organization, its page for the feature is turned off, or the endpoint doesn't serve it. The endpoint is Security posture.